A finance analyst at a logistics company was drafting next quarter's software forecast when a colleague mentioned that people trying Claude's coding and work tools for the first time might arrive with some spending already covered. She wanted to know whether that was real and how much it came to.

It was real. On June 2, 2026, Anthropic's Claude changelog announced Claude Enterprise per-seat activation credits. The amount was $1,000 in usage credits for each eligible new user of Claude Code and Claude Cowork. The offer applied to organizations on usage-based Claude Enterprise plans, so the analyst first had to confirm that her company's plan was of that kind. Because the credits were granted per seat, the $1,000 figure attached to each qualifying person individually. The announcement noted that terms apply.